Unpacking every archive from a Claude data export into one shared folder risks losing data, since identically named files may overwrite one another. Giving each ZIP file a folder of its own prevents this. Multiple archives appear for two reasons: some newer chats may come in a separate ZIP file, and a large export may divide the list of artifacts among several. Those newer chats can have long tool results shortened and some details omitted.